# Decision Guide: Is Your Project Affected by Anthropic's Python SDK 1.0?

Four questions help sort out whether a project needs changes for version 1.0 of Anthropic's Python SDK.

**Do any Messages calls pass `temperature`, `top_p` or `top_k`?**
If so, those calls need editing. The three parameters were long deprecated on Messages methods, and Python SDK 1.0 removed them.

**Does the project use the tool runner with `compaction_control`?**
If it does, that code has to change too. The tool runner's client-side `compaction_control`, another long-deprecated feature, is gone in version 1.0.

**Does the project use `AnthropicBedrock` without setting an AWS region?**
A yes means that a region must now be configured. `AnthropicBedrock` used to fall back to `us-east-1` in that situation, and in Python SDK 1.0 it raises an error instead.

**Does the project depend on httpx-based tracing or mocking tools, such as OTel, Sentry or respx?**
Then it should run the following at startup:

```python
import httpx2

httpx2.alias_httpx()
```

The last two questions differ in how a mistake shows itself. A missing AWS region announces itself, because `AnthropicBedrock` raises an error. A missing `httpx2.alias_httpx()` call gives no such signal: according to Anthropic, the httpx-based tools stop seeing SDK traffic and no error is raised. For that reason, the tooling question has to be answered by inspecting the project rather than by waiting for a failure message.